**With eli5, do I just put my topic right after the slash command?**

Yes. To invoke the eli5 skill from the eli5 plugin in the GitHub repository anthropics/claude-plugins-community, you type the slash command `/eli5` and follow it with whatever you want explained. The plugin's README gives this example:

```
/eli5 how does DNS work
```

The skill's instruction file, `eli5/skills/eli5/SKILL.md`, takes in the topic through its last line:

```
Topic: $ARGUMENTS
```

In the example above, the topic passed in through that line is "how does DNS work". The file's instruction to Claude is to explain that topic to someone who knows nothing about it, using an HTML artifact with big pictures and few words.